Live-preview deltas in Claude Managed Agents (beta), the `event_delta` events holding pieces of assistant text, have exactly one recipient: the connection that opted in with `event_deltas[]`. Delivery lasts only while that connection stays open. The rule is the same for the session-level stream (`GET /v1/sessions/{id}/events/stream`) and for each thread stream (`GET /v1/sessions/{sid}/threads/{tid}/stream`). Reconnecting replays nothing, and no request exists for getting missed deltas sent again.